For a year, a veterinary-clinic scheduling product has called Claude on Amazon Bedrock. The lead developer has two wishes that seem to conflict: she wants new Claude features in the product on roughly the day they ship, and the company wants to keep paying through its AWS relationship.

Claude Platform on AWS addresses both. Unlike Claude on Amazon Bedrock, it is operated by Anthropic. Billing runs through AWS Marketplace, and feature access is typically same-day. The word "typically" matters when planning a launch: same-day access is the usual pattern and not a guarantee for every feature.

Because her team already uses Bedrock, they don't have to work out the move from scratch. Anthropic provides a migration guide for existing Bedrock users who switch to Claude Platform on AWS, and following it is the way to start.